# Shopping agent and merchant agent compared

The `anthropics/commerce-agents` repository (Claude Commerce Agents) builds its two agents with parallel structures but different jobs.

**Work performed.** The shopping agent searches, compares, plans, fills the cart, answers questions about orders and policies, and remembers what a customer tells it. The merchant agent explains performance, maintains listings, acts on inventory and order alerts, prices and promotes, and drafts campaigns. Its writes are never applied directly: each one is a staged change that the host's approval surface applies.

**Flows and backends.** Each agent has five flows, stored as skills. A deployment connects each agent to its own systems by implementing a backend.

| | Shopping agent | Merchant agent |
|---|---|---|
| Skills | `shopping-agent/skills/` | `merchant-agent/skills/` |
| Backend to implement | `StorefrontBackend` | `MerchantBackend` |
| Systems covered | catalog, cart, order, policy | analytics, catalog, inventory, pricing, campaign |
| Core package (import) | `shopping-agent-core` (`shopping_agent`) | `merchant-agent-core` (`merchant_agent`) |
| Messages API package (import) | `shopping-agent-runtime` (`shopping_agent_runtime`) | `merchant-agent-runtime` (`merchant_agent_runtime`) |
| Agent SDK package (import) | `shopping-agent-sdk` (`shopping_agent_sdk`) | `merchant-agent-sdk` (`merchant_agent_sdk`) |

**Where the code differs.** Both core packages hold types, the backend, the prompt, tool contracts, gates and an executor, and the merchant core adds change guardrails. The shopping runtime provides `ShoppingAgent`, the turn loop, while the merchant runtime provides `MerchantAgent` plus the analysis delegate. The shopping SDK package has a console, and the merchant one has an approving console. For Managed Agents, `shopping-agent/managed-agents/` holds a manifest and storefront MCP server, and `merchant-agent/managed-agents/` holds a manifest, merchant MCP server and scheduled digest.

**What they share.** Config, fencing, memory, skills, grounding, presentation, the executor frame and events live in `commerce-common`, imported as `commerce_common`.